While browsing the `mods` folder of the anthropics/claude-code repository, a hobbyist notices that the analytics folder has a manifest like any other plugin. He considers copying it to his laptop and pointing Claude Code at it to see it run.

The folder is the source of the `telemetry` mod, which ships inside Claude Code, and it is not meant to be installed or loaded with `--plugin-dir`. The manifest is there so that the folder reads like every other plugin, not so that it can stand alone.

The CLI seats this mod itself, on every build whose own analytics are on, and nowhere else. The published folder is the source as built into the binary, so he can read it for study, starting with `hooks/register.ts`, the module, and `types/index.d.ts`, the contract for `$.telemetry`.